Suppose your customer-facing product built on Claude needs supported Covered Models (models that require data retention) under Legacy zero data retention. If your company has no promptable offering, meaning no product where outsiders prompt the model for open-ended responses, your account team or Anthropic support is where to request this access with no extra terms. That path is closed to companies that have one. The other path is to accept separate terms, shown in the Verification Portal after Enterprise Frontier Safeguards (beta) approval once an organization is **Customer use**; with a promptable offering, only eligible customers may be given the access.